However he words his request, a training coordinator gets uneven results on a formatting-heavy task, and he wonders whether packaged know-how could make Claude more dependable at it. Anthropic says Agent Skills generally fall into two categories, and his need matches the one called capability uplift skills. A capability uplift skill helps Claude do something that the base model, meaning the model without the skill loaded, either can't do or can't do consistently. It works by encoding techniques and patterns that produce better output than prompting alone. Anthropic points to its own document creation skills as good examples. The other category, encoded preference skills, covers workflows in which Claude can already do each piece and the skill supplies the team's sequence.